**Q: How old can a search result be before the enterprise-search plugin starts doubting it?**

Anthropic's enterprise-search plugin handles this in its knowledge-synthesis skill (anthropics/knowledge-work-plugins), which uses freshness, meaning how recent a result is, as one input to confidence. The scale has four steps. A result from today or yesterday gives high confidence about the current state of things. One from this week gives good confidence. A result from this month is rated moderate, because things may have changed. Anything older than a month gets lower confidence, and the skill tells Claude to flag it as potentially outdated. Freshness is assessed alongside authority, which is the skill's ranking of source types.